**`run_tests` as an async tool: what requests 2 and 3 carry**

`run_tests` is a coding agent's custom tool that takes 4 minutes, in a Claude API example on `claude-opus-5-6`. After the first request prompts Claude to call it, request 2 goes out right away with a `status: "running"` result. Claude says that the tests are running and calls `wait`, the tool for waiting on a result. The application leaves that call unanswered until the tests finish. Request 3 then holds a result for `wait` and a second result for `run_tests`, and Claude reports which test failed.